**Borderline document, unknown price tier**

*Contract is around 280,000 characters. Claude Haiku 5.5. Cheap rate or expensive rate?*

Measure it instead of guessing: run the document through token counting on the Claude API with the model set to `claude-haiku-5-5`.

The result tells you which prices apply. Claude Haiku 5.5 bills prompts over 100,000 tokens at its long-prompt prices, $0.50 USD per million input tokens and $2.50 USD per million output tokens. At or under 100,000 tokens, the rates are $0.10 and $0.50.

Your document is a close call. At the rough rate of 1 token per 2.8 characters seen on the sample sublease in Anthropic's legal summarization guide, 280,000 characters works out to about 100,000 tokens, right at the threshold.